**Worked Example: A Civil Element Chart with `/claim-chart`**

Suppose a US lawyer for a plaintiff wants to see which elements of a pleaded count still lack evidence. She uses the `/claim-chart` skill from the litigation-legal plugin in Anthropic's anthropics/claude-for-legal repository:

```
/claim-chart --civil --count <name>
```

**Required inputs.** Civil mode needs the cause of action (or defense) and the side, so she names the count and says she acts for the plaintiff.

**The element list.** The skill directs Claude to `references/element-templates.md` in the skill directory for a baseline. Before mapping, Claude is to confirm with her the controlling pattern instruction or statute. The notice on the finished chart makes the same point: listed elements come from pattern jury instructions, the Restatement, or claim language as parsed, while the controlling authority in her jurisdiction may differ and always controls. The notice names CACI, NYPJI, the circuit's pattern charge, the governing statute, and a Markman order (a patent claim-construction ruling) as such authorities.

**The documents.** Before working with her evidence, Claude is told to ask whether any of it was obtained through disclosure or discovery in legal proceedings. A yes brings in the skill's US guidance that protective orders and Rule 26(c) may restrict use and that the order should be checked. For other jurisdictions the skill notes that similar restrictions commonly apply and points to the local rule. She would then confirm that the use is within the same proceedings, that she has permission or consent, or that the documents are now public. Absent that confirmation, Claude is to flag that disclosed documents may have use restrictions.